A client inspecting how a Claude Managed Agents session orchestrates several agents will see one of two resolved shapes. One is a three-member configuration copied onto the session when it is created, `BetaManagedAgentsSessionMultiagent20261001`. The other is a coordinator topology, `BetaManagedAgentsSessionMultiagentCoordinator`. In the beta Sessions API, the union covering both is called `BetaManagedAgentsSessionMultiagent`.